A retail company routes all its model traffic through a third-party LLM gateway. The gateway's settings screen has one field for a bearer token and no way to sign requests with AWS Signature Version 4 (SigV4). The platform engineer is about to create a permanent key in the AWS Console and paste it in.

Claude Platform on AWS, the Anthropic-operated platform reached through an AWS account, offers short-term API keys for this case. A short-term key is a time-limited token generated from AWS credentials, and it replaces a long-lived key provisioned in the AWS Console. It suits workloads that hand a credential to a separate process: an LLM gateway, a serverless function, or a tool that supports bearer-token authentication but not SigV4.

The engineer generates the token with one of AWS's token-generator libraries, in a process that holds AWS credentials, and gives it to the gateway. It is sent as `Authorization: Bearer <token>`.